Sandbox code sometimes can't do its job without an API key or access token that a different organization owns, and the call can't be relocated. For that case, Claude Managed Agents (beta) lets the organization that runs the session name the owner as an exception, after which the owner's credentials work in the sandbox like its own. The exception also opens a path for malicious sandbox code to send your data to that organization, so reserve it for organizations you would trust with all sandbox contents. The feature is the list of trusted organizations.